**One configuration for a mixed Windows, macOS and Linux fleet**

A single Claude Desktop on 3P configuration can serve devices whose credential helper (the token-printing executable) lives at different paths. The macOS and Linux location goes in `inferenceCredentialHelper`. A second key holds the Windows location, for example `C:\Program Files\Corp\cred-helper.exe`; macOS and Linux devices disregard it, and Windows devices launch that file using the same arguments, timeout, cache time and environment variables as the main helper. That second key is `inferenceCredentialHelperWindows`.